The empty portal check is part of the lead-triage skill in Anthropic's small-business plugin. If a HubSpot pull returns zero contacts of any lifecycle stage, the skill treats the portal as empty rather than wrongly filtered. Claude is told to say so in one line, offer HubSpot's own setup (`manage_onboarding`, action `SET_GOAL`) or the "No HubSpot?" path that scores a CSV export or pasted list, and skip any diagnosis of lifecycle stages. The contact count is the test. The `onboarded` flag from `get_user_details` never decides it alone, because a portal can report `onboarded: false` while holding hundreds of contacts.